`agents.New`, written `client.Beta.Agents.New` in the Anthropic Go SDK, should not be called in an application's request path. Agents in Claude Managed Agents are persistent, so one call is enough. Save the ID it returns, then hand that ID to every later `sessions.New` call (`client.Beta.Sessions.New` in Go). In this fragment of the session parameters, `storedAgentID` is the saved value:

```go
Agent: anthropic.BetaSessionNewParamsAgentUnion{
    OfString: anthropic.String(storedAgentID),
},
```